**`chat.editor.fontSize` and `chat.editor.fontFamily` in the Claude Code chat panel**

`chat.editor.fontSize` sets the size of diffs, in pixels, in the Claude Code VS Code extension's chat panel, and it requires Claude Code v2.1.300 or later. When the **New Look** design setting (`claudeCode.newLook`) is on, a size you set there also applies to code blocks and tool output. `chat.editor.fontFamily` sets the font of code blocks and tool output. These chat font settings also style VS Code's built-in chat.